A program manager at a research institute must help a team write up what comes next after its main aim proved unreachable. Brainstorming sessions have gone in circles, and she wants an ordered procedure.

The Problem Inversion Strategies reference in Anthropic's Bio-Research plugin, under the scientific-problem-selection skill, supplies one. Its framework for Comparable Goal Substitution, which means pursuing a different but equally valuable goal, has six steps:

1. State the original goal.
2. Give the specific reason it failed.
3. List what can be done with current data and tools.
4. Generate comparable goals, with room for three options.
5. Analyze which is most valuable.
6. Decide how to frame it, as a communication strategy.

She can run the next session in that order, so that candidate goals follow from the capabilities listed in step 3.